**Zoom Probe SDK**

The Zoom Probe SDK is a web diagnostics SDK, according to the overview page of the probe-sdk skill in the partner-built Zoom plugin, which is published in Anthropic's knowledge-work-plugins repository on GitHub. It is used to validate three things: media devices, network quality and browser capability. These checks come before meeting or session workflows. The Zoom plugin that contains the skill is a Claude plugin for planning, building and debugging Zoom integrations, and the overview file sits at `partner-built/zoom-plugin/skills/probe-sdk/probe-sdk.md`.